# Worked example: from a one-off renewal audit to a weekly routine in Claude Cowork

Dana leads customer success for a segment and needs a renewal risk audit, meaning a score for every account renewing this quarter based on usage, sentiment, and open executive commitments. Claude Academy lists this Sales use case for Claude Cowork at 15 minutes.

She starts by dragging `q3-renewal-book.csv`, `usage-90d-by-account.csv`, and `exec-commitments-open.md` into a folder named Renewals / FY26-Q3 and pointing Cowork at it. Cowork reads those files, and the audit and its artifact link are written back to that folder.

Her prompt asks for a red/yellow/green score and a reason for each account renewing in the next 90 days, published as an artifact. Because she also wants a save plan, she appends "for every red, suggest the next action and who runs it".

After giving feedback on the draft, she keeps the work, referring to the Sales plugin's `/pipeline-review` skill:

```
Make what we've done in this task so far into a skill, or edit the /pipeline-review skill with my feedback.
```

The customized skill now holds her scoring rubric, usage thresholds, and save-play library. She shares it with the segment's customer success managers and account executives, so all of them run an identical audit.

Finally, she schedules it from the prompt:

```
/schedule Every Monday at 7am, rerun the renewal risk audit on the current 90-day book, refresh the artifact, and DM me any account that moved to red since last week.
```

Opening Scheduled in the Cowork sidebar is the other way to set up the same task.